About 1,200 rendered words, or 3 pages, is all the room a differentiated math plan for the teacher gets. If a draft runs long, tier prose and the overview are cut first, while the closing parts (Flexible Grouping, Why this works, Next Steps) are touched only afterward. The two "Why this works" entries, numbered (1) and (2), must survive any cut. This length budget governs the `teacher_plan` document in the math reference of the `k12-lesson-differentiation` skill, published in the GitHub repository anthropics/k12-teacher-skills.